`start_convex_app` is the tool in the Convex connector for Claude that helps with starting a Convex app. It returns three things: a scaffold command, template recommendations and setup steps. Like the connector's other tools, it hands back instructions only, so the scaffold command comes back as text and the tool does not run it.